**Planning for more than one reply per user question**

One user question may require your application to send tool results several times before an answer appears. Consider code from Claude Sonnet 5.6 that needs another lookup after processing the first. Your result lets the code proceed from where it halted, and the Claude API's next response may ask for further results through new programmatic `tool_use` blocks. If nothing more is needed, the code execution finishes and the model continues its turn. This pause-and-resume cycle is normal behavior for programmatic tool calling, which requires code execution tool version `code_execution_20260120` or later.